An essay-feedback platform on `claude-sonnet-5-5` continues students' revision threads in bulk. Its developer wrote a script that hashes every stored thread and compares hashes before submission, so that an accidentally altered thread gets rejected rather than quietly processed.

Message Batches can reject many such threads itself. Thinking blocks in the history go through the prefix check, which fails when content before a block changed after Claude produced it, or when a thinking block between others was left out or moved. Set `prefix_mismatch_behavior` to `"error"` on the item, and a failing block makes that item resolve as `errored`:

```json
"params": {
  "thinking": {
    "type": "adaptive",
    "block_binding": {"prefix_mismatch_behavior": "error"}
  }
}
```

The setting's beta header is `anthropic-beta: thinking-binding-controls-2026-08-01`. Left unset, the item never gets the 400 error; invalid blocks are dropped or, on some models, can be let through.